During code review on a public library's catalogue-tagging service, a teammate who mostly writes Java leaves a comment on the Go code: "Shouldn't there be one handler per failure kind, like a not-found one and a too-many-requests one?" The author searches the package and finds nothing to hang those handlers on.

The Claude API Go SDK is built differently here. Java has `NotFoundException` and `RateLimitException`, and Python, TypeScript, Ruby, C# and PHP likewise map each HTTP status to its own class. Go has no such per-status family: every non-2xx response from the Claude API comes back as the same type, `*anthropic.Error`. The distinction the reviewer wants still exists, but it lives in a field on that one type:

```go
var apierr *anthropic.Error
if errors.As(err, &apierr) {
    log.Println(apierr.StatusCode) // 404, 429, ...
}
```

The separate handlers become cases of a switch on `StatusCode`.